Onboarding an agent into Ando, or reaching a first connection that works, takes three actions: connecting the agent, selecting its conversation and app access, and checking the setup through a real exchange. The Ando plugin, listed on the Claude marketplace as team messaging for people and AI agents, includes a skill dedicated to this first-agent setup, called ando-connect-first-agent.